**Q: I've used the Claude API's workspace member endpoints for people. How do I list or add service accounts in a workspace, and can I keep using my Admin API key?**

Service accounts have their own path. List Service Account Workspace Members is a `GET`, and Create Service Account Workspace Member is a `POST` to the same address:

```
GET  /v1/organizations/workspaces/{workspace_id}/service_accounts
POST /v1/organizations/workspaces/{workspace_id}/service_accounts
```

Your Admin API key will not work here, because these two endpoints do not accept Admin API keys. Each requires an OAuth access token with the `org:admin` scope. You can obtain such a token from `ant auth login --scope org:admin` or from a workload identity federation rule.